**Troubleshooting guide: common issues in converting instrument data to ASM**

The instrument-data-to-allotrope skill, part of Anthropic's bio-research plugin in anthropics/knowledge-work-plugins, includes an ASM schema overview. ASM stands for Allotrope Simple Model, a JSON-based format for laboratory instrument data. The overview names three common issues in conversion: missing fields, unit variations and date formats. This guide matches each symptom to the overview's answer.

**If an expected field is absent from the output.** A gap does not have to mean the conversion went wrong, because some instrument exports simply lack some ASM fields. The overview's advice is to report how complete the result is. Its example function, `report_completeness(asm, expected_fields)`, works in three lines:

```python
def report_completeness(asm, expected_fields):
    found = set(extract_all_fields(asm))
    missing = expected_fields - found
    return len(found) / len(expected_fields) * 100
```

The first line gathers every field present into a set. The second subtracts that set from `expected_fields` to identify what is lacking. The third divides the count of found fields by the count of expected fields and multiplies by 100, giving a percentage.

**If units look different from the instrument's.** This is the unit-variation issue: instruments may format units differently, and the allotropy library normalizes them.

**If a timestamp needs writing.** ASM uses ISO 8601 for dates and times. The overview's sample value is `2024-01-15T10:30:00Z`, which puts the year first, then month and day, followed by a `T` and the time of day.